An operations lead at a travel company keeps an inventory of every add-on her team connects to Claude, with the exact name of each tool it brings. A colleague has asked to add one that checks whether web pages are ready for AI agents, and she needs to fill in its entry.

The add-on is WebMCP Evaluator, a plugin in the Claude marketplace that reviews one public HTTPS page and returns a build plan based on that page's content. Its marketplace listing shows three tools:

```
evaluate_webmcp
get_credits
reload_credits
```

She copies the names as written, in lowercase with underscores. One of the three, `evaluate_webmcp`, is named for the evaluation, while `get_credits` and `reload_credits` both have credits in their names.